**Managing scheduled work in Claude Tag**

Scheduled work in Claude Tag is the set of recurring tasks that a team has asked @Claude to run in Slack, such as a weekly campaign metrics digest that posts every Monday. It stays manageable after setup. A team can list what has been scheduled, and it can cancel an item later, so the one message that created a recurring report doesn't commit the channel to it permanently.